**Q: In my chat app, people can send Claude a new message while it's in the middle of searching files. Is there any sign in the result that the search got cut off because of that?**

There is, on Claude Code v2.1.354 or later. In the Python Agent SDK, the outputs of both search tools, `Glob` (file matching by glob pattern) and `Grep` (regular expression search), have an optional `stoppedByMessage` key. It is True when a message sent to Claude stopped the search. The key is optional and depends on the Claude Code version, so look it up without assuming it exists:

```python
# output is a Glob or Grep output dict
if output.get("stoppedByMessage"):
    print("A message to Claude stopped this search")
```